**Finding an async tool loop in your language**

A developer who needs a Claude async tool loop in Go, Java, PHP, Ruby, Rust, C#, TypeScript or Python can start from an existing program. Assemble it by putting its five parts into a single file in sequence. Expect the same gaps that the reference Python loop has, such as no progress updates and no user messages after the first. All eight programs are in the Messages API tutorial "Build an async tool loop". For a language other than Python, add `?sdk_languages=<name>` to its URL, for example `?sdk_languages=go`.